The tier 1 audit script is a short program that loads all cases of an eval for a Claude API application and prints summary statistics. Its report should include the duplicate rate, counting both exact duplicates and near duplicates. It should also show the balance of labels or categories, along with two length distributions: one for the prompts and one for the expected answers. The script runs over the entire set, with no sampling.